**Keeping one helper away from GitHub**

Mei connects Claude Code to an MCP server named `github`, which supplies a set of external tools. One of her subagents should work only on local files, and she has started listing the server's tools one by one to exclude them.

The `tools` and `disallowedTools` fields accept entries for a whole MCP server:

- `mcp__github__*` in `tools` gives the subagent every tool from that server.
- `mcp__github` or `mcp__github__*` in `disallowedTools` withholds that server's tools.
- `mcp__*` in `disallowedTools` withholds every MCP tool from any server.

This definition removes the `github` server's tools and keeps the subagent's other tools:

```yaml
---
name: local-only
description: Inherits every tool except those from the github MCP server
disallowedTools: mcp__github
---
```

Server names that contain `__` need care: withholding `mcp__reports` also removes the tools of a server named `reports__v2`.